Say an agent in self-hosted Claude Managed Agents should summarize a CSV file and write a report. You drop the CSV into the agent's working directory, then send the message, and later open that directory to pick up the report. This direct handling, with files placed before the message and read afterward, is the method for sandboxes that run on a worker that you start.